**Claude can't look up how it's being graded**

While a Claude Code plugin is being tested, Claude has no means of opening the case definitions. The graders that decide pass or fail, the prompt stored in the case definition, and the neighboring cases all stay out of its reach. `claude plugin eval`, included from Claude Code v2.1.269, achieves this by denying each run read access to the eval directory, which is `evals/` by default.